**Steps to resume a session saved on my SSH host from Claude Desktop? And which model will it use?**

On Amazon Bedrock, with Claude Desktop 6.28899.6 or later and a Linux or macOS host:

1. In **Code**, start a new session on the SSH host, in the folder that the earlier Claude Code session ran in.
2. Before sending anything, type `/resume` in the message box. Select **Trust workspace** if Claude Desktop asks.
3. Select a session and send a message.

The session resumes with the model and effort level that were selected when you typed `/resume`, so choose the ones you want before that step. The device, the host and the saved session must all use Amazon Bedrock.